**Q: Can upgrading a Claude model actually lower our API spend? Ours is two generations old within its tier.**

It can. When a Claude API workload runs a model a generation or two behind the current one in its tier, the upgrade can be the cheapest lever, so check it before stepping down a tier. In Anthropic's published runs, the cheapest upgrade was often the new model at a lower effort setting.

The saving is not guaranteed. On a coding benchmark, Claude Fable 5.2 at its default effort cost more per solved task than Claude Fable 5.1. On one research benchmark, Claude Fable 5.2 cost less per task but scored lower. Measure cost and quality on your own workload before counting on a saving.